Higher-than-default effort is a legitimate entry in a Claude API latency sweep. Effort sets how many tokens the model spends and, in a loop, usually changes the number of calls, so the sweep runs above the default as well as below it, within the levels the model accepts. A higher level is a lever that costs money. The amount it adds to each task is counted against the cost limit.